Thinking touches two resources in a Claude Messages API conversation: the context window and the prompt cache. On the context side, thinking counts against the window, and earlier thinking blocks, the response blocks that carry Claude's reasoning, stay in the conversation and count as input. Which of those earlier blocks are kept depends on the Claude model. On the cache side, some changes invalidate the prompt cache. Changing the thinking type between requests, for example, makes cached messages miss. Thinking block clearing frees the space that old blocks take up.